**How CLAUDE.md handles extensions to the Linear bridge**

The CLAUDE.md file of the Linear × Claude Managed Agents quickstart sets a rule for extensions: Claude offers them only after the base bridge works, and it asks the user which ones, if any, they want. Six options are listed: a GitHub repo mount, MCP tools, outcomes, multiagent, a memory store and custom tools. Changes to the agent are made in `agents/linear-assistant.md`. Changes to the session side are made in `src/agent.ts`. An extension may involve one of these files or both.